**Q: Every so often I get a fresh export that I have to bring into Google Sheets and compare with the last one, and I always lose track of what the original data looked like. Does the Automations.app plugin for Claude address this?**

It has a skill aimed at that routine. In Google Sheets Skills - Automations.app, a Claude marketplace plugin, the google-sheets-csv-import-and-reconciliation skill is for planning Google Sheets imports and reconciling new exports with prior ones. The listing adds that it does this "while keeping an auditable raw snapshot." That part speaks to your problem of losing the original, because the raw data is retained in a form that can be checked while the new and earlier exports are reconciled.